**Q: When a participant in a breakout room asks for help, how does my Zoom Windows Meeting SDK app find out, and what can it do about it?**

Implement the `IBOAdminEvent` listener interface and override `onHelpRequestReceived(strUserID)`, which delivers the ID of the user asking for help. The admin then has two choices on `IBOAdmin`, the Admin role's interface. `JoinBOByUserRequest(strUserID)` joins that user's room to help, and `IgnoreUserHelpRequest(strUserID)` dismisses the request. The breakout rooms example in the Zoom plugin (Anthropic's knowledge-work-plugins repository) keeps an `IBOAdmin*` member named `m_admin` in its `BOAdminEventListener` class. It joins the room and leaves the ignore option commented out.

```cpp
void onHelpRequestReceived(const zchar_t* strUserID) override {
    // Option 1: Join their room to help
    m_admin->JoinBOByUserRequest(strUserID);

    // Option 2: Ignore the request
    // m_admin->IgnoreUserHelpRequest(strUserID);
}
```